**Q: If someone copied a token off one of our Claude Code runners, would it work against the Anthropic API without going through our self-hosted Agent Proxy?**

That depends on the token. By default, a runner (the pod, VM, or container that takes a session) and its sessions hold tokens that work only through an Agent Proxy for their environment. The proxy keeps the Anthropic tokens, the ones that the Anthropic API accepts directly, in its memory.

The default doesn't cover every case, because some tokens also work without the proxy. A session on a runner that registers directly is one example of a session whose tokens work that way.